**What exactly gets checked about the advisor model when I save an agent in Claude Managed Agents?**

Two conditions, and failing either one returns a 400. First, the advisor model, which is the model the primary thread consults for mid-turn guidance, must meet a minimum capability bar. Second, the agent's own model must not be more capable than its advisor. A tie is fine, so models of equal capability can pair.

The check runs when the agent is saved, which means a bad pairing surfaces at configuration time. If you have used the advisor tool on the Messages API (`advisor_20260301`), you already know the allowed combinations: Claude Managed Agents (beta) mirrors that tool's executor-advisor table, with the agent's model in the executor role.